**Q: Strange one: the final response of my long turn has an empty `content` array, but I watched text stream in. Where did it go, and may I show it to the user?**

The response stopped in the middle of a block. With Resumable Messages on the Claude API (beta, header `resumption-2026-10-08`), `content` carries complete blocks only, so an unfinished block is omitted, and the array can end up empty. The partial output is readable in two places: the `incomplete_content` field, or the stream events of that block. An item looks like this:

```json
"incomplete_content": [{ "type": "incomplete_text", "text": "An ind", "citations": null }]
```

Displaying it is allowed for any stop except `refusal`. Since `incomplete_content` is informational, don't send its items back in `messages`.